Each Agent Skill exists as a directory that contains instructions, executable code and reference materials, arranged much like an onboarding guide written for a new team member. This structure is possible because Claude operates in a virtual machine (VM) with filesystem access. By using that VM environment, Skills provide capabilities beyond what prompts alone make possible.